# Design Note: Work Items and Their Success Measures in the MCP Governance Working Group

The charter of the Model Context Protocol (MCP) Governance Working Group (WG) lists work items with target dates and, separately, success criteria at six months (by 2027 Q2) and twelve months (by 2027 Q4). Several items have a matching criterion that asks for more than delivery.

**Decision recording.** The item "Decision-recording convention: what is decided, who ratifies, where" is championed by Sarah Novotny, sits in Planning and targets 2027-01-31. Writing the convention does not meet the six-month bar. It has to be adopted and then applied to 3 or more recorded meetings.

**Community values.** Sarah Novotny also champions publishing the community values doc under `docs/community/` by 2027-02-28. No other work item is marked In progress. Its six-month criterion sets an order of events: the draft collects at least 3 substantive community comments, and the doc lands afterwards.

**State of MCP Community.** The work item covers setting a cadence and publishing the first post. It is in Planning for 2027-05-31 and has no champion yet. The twelve-month criterion looks one step further and asks for a second published post.

**Mentorship.** At twelve months, the onboarding and mentorship culture is measured by outcomes on the contributor ladder: at least 3 tier-promotion mentions that cite the WG's work.

**Ways to contribute beyond code.** This page shares the 2027-05-31 target, the Planning status and the undetermined champion with the "State of MCP Community" item. None of the listed success criteria names it.